**I've been assuming Twelve Data in Claude is purely a price feed, so I'd need something else to look at a company's books or who runs it. Is that the case?**

That assumption is mistaken, because the Twelve Data connector for Claude also gives access to company fundamentals. On the financial side, these include income statements, balance sheets, cash flow and earnings history. The connector also covers analyst ratings, insider transactions and key executives, so information about who runs a company is part of what it offers. One condition applies: according to the Claude marketplace listing, extended fundamentals are among the premium datasets that Twelve Data's paid plans unlock.